**Comparison: two review skills and the limits they work within**

LinkedIn Ads Optimizer – Automations.app is a Claude marketplace plugin filed under Marketing, APIs and Finances. It carries the Verified developer tier, which marks plugins from developers whose identity Anthropic has verified. The developer in this case is Automations.app.

According to its listing, the plugin's 12 skills are evidence-first and read-only, and the plugin makes no account writes, uploads or spend. Two of the skills show how that general rule appears at the level of a single task.

| | `linkedin-ads-budget-bidding` | `linkedin-ads-creative` |
|---|---|---|
| Action | Reviews | Audits |
| Subject | LinkedIn Ads budgets, pacing, bid strategy, frequency and cost tradeoffs | LinkedIn B2B ad creative, formats, copy, landing pages and offer-message match |
| Stated condition | Does not change spend or forecast unsupported outcomes | Works from approved screenshots or existing assets |

The conditions differ in kind. For the budget and bidding skill, they restrict what it does: spend stays as it is, and outcomes that lack support are not forecast. For the creative skill, the condition concerns what it works from, namely screenshots that have been approved or assets that already exist.

An advertiser asking about pacing or frequency would turn to `linkedin-ads-budget-bidding`. One asking whether the offer and the message match, or about ad copy and landing pages, would turn to `linkedin-ads-creative`.